Across 136,500 lines of reviewed code, 473 issues turned up during one aircraft-software team's first month with Bito, and 22% of the suggestions Bito made were taken as written, with no changes. Anthropic's Bito case study attributes these numbers to On-Board Data Systems, known as OBDS, which develops software for aircraft.